A board-game rules helper caches its long rulebook and chat history to speed up replies. Since that change, the size meter that decides when to condense a chat barely moves.

The Python app triggers on-demand compaction, the Claude API beta (header `compact-2026-09-04`) that summarizes a conversation when asked, from the `usage` of the last `claude-opus-5-6` response. The basic estimate of the next request's size is `input_tokens` plus `output_tokens`, with output counted because the next request sends the reply too. Under prompt caching, `input_tokens` covers only the tokens after the last cache breakpoint, so the two cache fields have to be added:

```python
usage = response.usage
conversation_tokens = (
    usage.input_tokens
    + usage.output_tokens
    + usage.cache_read_input_tokens
    + usage.cache_creation_input_tokens
)
```

That total is then compared with a limit the developer chooses below the model's context window.